`values.yaml` and `config/mcp-proxy.yaml` are the two files that can hold the settings of `mcp-proxy`, the proxy in the Claude Enterprise MCP tunnel stack. A Helm deployment uses the first and places the fields under `gateway.config`. A Docker Compose deployment uses the second. In either case, an operator who edits a setting on an install that is already running must then apply the change.